When a Terraform configuration needs to know the creation time of an Anthropic RBAC (role-based access control) Role, or the time of its latest update, the Anthropic Terraform provider returns both values as strings in the RFC 3339 datetime format. The creation time is in `created_at`, and the most recent update time is in `updated_at`. Both are read-only attributes of the data source `anthropic_beta_rbac_role`.

```
created_at  (String)
updated_at  (String)
```